Which Go service should a Claude batch job use? That depends on whether any beta feature is involved. Ordinary Message Batches (Messages API requests processed asynchronously at half the standard price) go through `client.Messages.Batches`. Once a beta is needed, every batch type takes the `Beta` prefix, for example `BetaMessageBatchResultsParams` when reading results, and the calls move to `client.Beta.Messages.Batches`.

```go
stream := client.Beta.Messages.Batches.ResultsStreaming(ctx, batch.ID, anthropic.BetaMessageBatchResultsParams{})
defer stream.Close()
```